**Replacing a script that assembles every run**

Ines is the only engineer at a small museum. Every Monday her script picks an agent, chooses its container setup, and sends the same opening instruction to summarize visitor feedback. She wants that combination saved once and able to run without her.

A Managed Agents deployment fits. It is a configured instance of an agent that binds the agent to everything needed to run autonomously: an environment, credentials, initial events and an optional schedule. The Claude API's beta endpoint `POST /v1/deployments` creates one and returns a `BetaManagedAgentsDeployment` object with `type: "deployment"`.

```json
{
  "name": "Feedback summary",
  "agent": "AGENT_ID",
  "environment_id": "ENVIRONMENT_ID",
  "initial_events": [
    {"type": "user.message",
     "content": [{"type": "text", "text": "Summarize visitor feedback."}]}
  ],
  "schedule": {"type": "cron", "expression": "0 8 * * 1", "timezone": "UTC"}
}
```

The environment defines the container configuration, and initial events (1 to 50) go to each session immediately after creation. The agent must exist and not be archived.